The browser's network panel is the place to find your authorization endpoint's URL when the endpoint redirects at once during a test of sign-up from a connector, which is part of the signing in with Claude beta on Claude Platform. Copy the URL from the panel, add `&idp_hint=claude` to it, and load the result. The parameter is the one Claude sends when a person clicks **Continue with Claude**.